Two pieces of information are mandatory when a Claude Tag Bundle gets a Google service account credential. One is the contents of the account's JSON key file, passed as a string in the secret field `key`. The other is the OAuth scope or scopes, written with spaces between them in `scope`, such as `https://www.googleapis.com/auth/devstorage.read_only`. Both sit in `auth` beside the type name `gcp_service_account_key`. The Claude Tag API that accepts them is in beta and open only to Claude Enterprise organizations.